**Q: Security posture isn't available to our organization right now. Can an admin still go in and read or clear the attestations we made earlier?**

Not on the Security posture page. While Security posture is turned off or not available to your organization, nobody can see or clear attestations or comments there. The data has not been removed, though. Anthropic stores each control's latest attestation, the record of how your organization stands on that security control, as fields (such as the control, value, and dates) and a comment (the written answer saved with it). Both parts are kept when Security posture in claude.ai is turned off or becomes unavailable to your organization.